**My teammate says a Claude task budget guarantees our research agent can never go over N tokens. True?**

That overstates it. A task budget, set with `output_config.task_budget` in the Claude Messages API, is an advisory token budget, so it shouldn't be treated as a guaranteed ceiling.

Its scope is the useful part: it spans a full agentic loop, meaning the whole multi-step run of your research agent, not one reply within it. That makes it a different control from `max_tokens`, which limits a response and ends it with `stop_reason` `"max_tokens"` when the limit is reached. Use `output_config.task_budget` to give the overall job a token budget, and keep setting `max_tokens` on each request.